A brief pause followed by a normal response is typical when a Claude request with `speed: "fast"` goes over its fast mode rate limit through an Anthropic SDK. The wait is usually short because of continuous token replenishment, and the call succeeds when capacity frees up. Behind this is the SDK's automatic retry behavior for `429` errors: as many as two retries under default settings, each preceded by the delay given in the `retry-after` header.